**`allowManagedHooksOnly` and custom status lines**

`allowManagedHooksOnly` is a setting that an organization can place in Claude Code managed settings. Once it is set, a user's custom status line, the script-driven bar at the bottom of Claude Code, disappears without warning. The only way to get a status line under this setting is a `statusLine` value in those managed settings. Ask your administrator whether the setting applies to you.